**Symptom lookup for operators: self-hosted Claude Managed Agents behind a model gateway**

A model gateway is a service that you run to receive the model calls of a self-hosted Claude Managed Agents server. Match what you observe to a row.

| Symptom | Setup | What to check | Fix |
| --- | --- | --- | --- |
| The gateway receives an API key although `ANTHROPIC_AUTH_TOKEN` is set | Default `anthropic` provider | `ANTHROPIC_API_KEY` is still present | Remove it from `.env` (Docker Compose) or the `cma-server-upstream` Secret (Kubernetes) |
| Values in `.env` aren't the ones in use | Default provider, Docker Compose | The shell holds the same variables, and its values override `.env` | Keep the variables in `.env` and unset the shell's copies on each command |
| Long replies fail | Any gateway | Streamed replies aren't passed on as they arrive | Configure the gateway to relay them on arrival, before restarting the servers |
| A new server pod doesn't start | `gateway` provider, Kubernetes | `cma-server-upstream` lacks the gateway key | Add the key before `helm install` or `helm upgrade` |

**Rows 1 and 2.** The default provider takes the gateway's address from `ANTHROPIC_BASE_URL` and its credential from `ANTHROPIC_API_KEY` or `ANTHROPIC_AUTH_TOKEN`. Adding the token and removing the key belong in a single change. Prefix every Compose command as follows:

```bash
env -u ANTHROPIC_BASE_URL -u ANTHROPIC_API_KEY -u ANTHROPIC_AUTH_TOKEN docker compose up -d
```

**Row 4.** With `env: { var: LLM_GATEWAY_KEY }` in the `credentials` block, the key is stored as `LLM_GATEWAY_KEY`. Names use capital letters, digits, and underscores, and the chart refuses one that it or the server already uses, such as `HTTPS_PROXY`.

**Rows 1 and 4.** The Secret is named differently when the server values file has `earlierNames: true`.